`CMA_review_pull_requests.ipynb` is a Claude Managed Agents cookbook that finds, proves and fixes the bugs in a pull request. Each step gets its own agent, equipped with only the built-in tools that the step needs. Both versions of the code are mounted as session resources, and every session is capped with a budget. A Managed Agents budget's amount is given in cents, so "500" means $5.